Most organization management calls on Claude Platform can be authenticated by setting one environment variable, `ANTHROPIC_API_KEY`, which both the `ant` CLI and a default Anthropic SDK client pick up on their own. For the Admin API, the value can be an organization-scoped API key that is linked to a user or a service account. The other option is a key that an organization admin creates in the Claude Console: the Admin API key, which begins with `sk-ant-admin`.